# How to run sandboxed Bash commands without prompts in Claude Code

Claude Code's sandbox isolates Bash commands from your filesystem and network. Auto-allow mode lets most of those sandboxed commands run without asking you first. The Boolean key `sandbox.autoAllowBashIfSandboxed` controls it.

1. **Choose a settings file.** The key works in user, project, local, or managed settings. An administrator who wants it `true` in managed settings must add it to the `sandbox` block of the highest-ranked managed source.

2. **Set both keys.** One turns the sandbox on, and the other skips the prompts:

   ```json
   {
     "sandbox": {
       "enabled": true,
       "autoAllowBashIfSandboxed": true
     }
   }
   ```

   Write the second key explicitly, because its default is `false`. It defaulted to `true` before v2.1.324. At `false`, your allow rules and permission mode decide what happens to each sandboxed command, an arrangement that the **Mode** tab of `/sandbox` labels regular permissions mode.

3. **Check the environment.** `CLAUDE_CODE_SUBPROCESS_ENV_SCRUB` switches auto-allow off.

4. **Review your ask rules.** A bare `Bash` ask rule, one that names the tool with no command pattern, may not prompt you anymore. Sandboxed commands can skip it, unless the session is in plan mode or auto mode.

5. **Know what the key doesn't cover.** A command that can't run in the sandbox takes the regular permission flow as usual. From Claude Code v2.1.345 on, the setting also doesn't approve commands in auto mode. If `permissions.blockReadsOutsideWorkingDirectories` is on as well, `autoAllowBashIfSandboxed` can affect who reviews a command that reads outside your working directories: you or the auto mode classifier.